So that benchmark dollar figures reflect how a customer's organization is metered, Anthropic priced its coding runs from their usage records and then checked them against a customer ledger. In every request, new tokens were treated as a 5-minute cache write, and the prompt carried over from before was treated as a cache read. This is the metering behind the Claude model costs reported on Anthropic's SWE-bench Pro subset.